**`page` on List Tunnel Certificates**

`page` is an optional string query parameter of List Tunnel Certificates (`GET /v1/organizations/tunnels/{tunnel_id}/certificates`), a deprecated beta endpoint of Anthropic's Admin API. The parameter exists, yet the list is not paginated. The reason is size: an MCP tunnel has at most two active certificates. This endpoint is superseded by `/v1/tunnels` on the Claude API and will be removed after a migration window.